**Identity providers in use when an SSO requirement changed**

When a verified domain's single sign-on requirement changes, the Claude Compliance API activity feed (`GET /v1/compliance/activities`) can also show which identity provider connections the domain routed to at that moment. The IDs look like "idpc_01Ab...", and their order follows the order in which the connections were added to the domain. An empty list means the domain had no connection to route to. This list is the `idp_connection_ids` field of the `org_domain_sso_enforcement_updated` activity, a string array that is optional in the schema.